Looking for a menu in which to pick an initial set of Claude API limits is unnecessary, because the initial set arrives without any choice by the organization. The monthly cost ceiling and the per-minute caps on requests and tokens are applied through automatic placement, and the organization can move up to a higher level as time goes on. Each of these levels is called a usage tier.